A 404 on a continue request that was sent while the previous Claude response was still streaming can be a timing problem. With message threads (beta on the Messages API, header `message-threads-2026-08-12`), a continue request names the previous response and sends only the new messages:

```json
"thread": {"type": "continue", "previous_message_id": "<previous response id>"}
```

The stream reveals that `id` early, in the `message_start` event, which makes it possible to continue too soon. Hold the next request until the stream delivers `message_stop`.